When Claude Code blocks each tool call that an organization's hook matches on one computer, a missing program is a possible cause. A hook is a command that Claude Code runs on the developer's computer, and its program has to be installed there first. The Enterprise Admin Console sends only the setting, never the program. The blocking happens when the program is missing and the hook has `onFailure` set to `block`. Console-delivered hooks require Claude Code 2.1.336 or later.